Ingrid is vice president of product at an energy-monitoring company. Ahead of a leadership review she has a nagging question: does the day-to-day work of her teams actually serve the goals the company set, or have the two drifted apart?

Her organization plans in Craft.io, a product management platform, and the Craft.io integration for Claude has a strategy capability aimed at this question. As the listing in the Claude marketplace puts it, the capability is to "Align tactical work with high-level strategy by managing portfolios, initiatives, objectives, and key results." Objectives and key results together are known as OKRs, and the listing counts strategic OKRs among the context that Craft.io gives Claude, along with work items and customer feedback. In Ingrid's case, the tactical work is what her teams do daily, and the four managed elements are the means of aligning it with company strategy.